**Questions and answers: when does C# code need `client.Beta`?**

The Anthropic C# SDK has two message paths. `client.Messages` uses non-beta types, and `client.Beta.Messages` uses the types in `Anthropic.Models.Beta.Messages`. These questions sort out which one applies.

*I want to use Managed Agents. Does the C# SDK support them?*
Yes, as a beta. The entry points are `client.Beta.Agents`, `client.Beta.Sessions` and `client.Beta.Environments`, along with related namespaces.

*Does a 128k-token response require the beta path?*
No, not on Claude 4+ models, which support that output length natively. Stay on `client.Messages`, assign `MaxTokens = 128000`, and use streaming. An `output-128k-*` header isn't needed.

*My `claude-opus-5-6` request was refused and nothing else happened. Is that a bug?*
It is the expected result when no fallback is configured, because refusal fallbacks must be opted into.

*How do I opt in, and on which path?*
Server-side refusal fallback belongs on the beta messages call. Set `Fallbacks = new Default()` and `Betas = ["server-side-fallback-2026-07-01"]`, which is the recommended default for `claude-opus-5-6` code. The feature is documented for the Claude API and Claude Models on Google Cloud (Anthropic managed) only.

*Will every refusal then be answered by another model?*
No. The `"default"` form re-serves a decline in the same call only when its category has a recommended fallback model. For other categories the request remains refused.